**"Change the System"**

"Change the System" is Strategy 4 among the mitigation strategies in the risk assessment skill of Anthropic's Bio-Research plugin. It poses this question: "Is there a different biological system with similar scientific value but lower technical risk?" The skill's example starts with intestinal epithelium, which is hard to manipulate genetically, and proposes liver as the alternative, because easier genetic manipulation options exist there.